A platform engineer named Tobias is writing one internal client that reads the change history of agent memories. His company reaches Claude in three ways: directly, through AWS and through Google Cloud. He has started three separate configuration blocks for version headers and wonders whether he needs them all.

He needs only one block. The example requests for the beta List Memory Versions endpoint, which returns the recorded versions in a memory store, send the same pair of headers on the Claude API, on Claude Platform on AWS and on Google Cloud (Anthropic managed):

```bash
-H 'anthropic-version: 2026-10-21' \
-H 'anthropic-beta: agent-memory-2026-07-22'
```

The value `agent-memory-2026-07-22` goes in `anthropic-beta`, and `2026-10-21` goes in `anthropic-version`. The URL and the authentication do differ across the three platforms, so Tobias keeps those per platform and shares the two headers.